**Q: I read Anthropic's interview with Salesforce's Meir Amiel and got the impression that the two companies have a financial tie as well as a technical one. Am I right?**

Yes, on both counts. Anthropic's interview with Amiel, Salesforce's President and Chief Trust and Infrastructure Officer, was published on December 18, 2026, and it closes with a disclosure: "Salesforce Ventures is an investor in Anthropic." On the technical side, the article says that the security teams of Salesforce and Anthropic had worked closely together on new security and privacy capabilities. Those capabilities are intended to make frontier AI more practical for enterprise use.